During a long refactoring session in Claude Code, Aiko sees one tool call fail with `No such tool available`, after which the conversation carries on. The call had an extremely long name, and she wonders whether her session is damaged.

What she saw is a repair. The Claude API accepts at most 200 characters for the name of a tool call in the conversation history, and it rejects a longer one like this:

```text
API Error: 400 ... tool_use.name: String should have at most 200 characters
```

To avoid that rejection, Claude Code cuts such a name to 200 characters at two points: when the response arrives and when it loads a saved conversation. The call then fails with the `No such tool available` tool error, and the conversation continues without the API error. Before v2.1.281, the overlong name stayed in the history instead.